Before an investor sits down with a fund manager, the preparation can include reading the fund's latest reporting, finding what changed since the last period and writing questions in priority order. The Chronograph LP plugin for Claude has a skill for this work. It takes the side of the LP (investor), which means the user is the LP rather than the GP (fund manager). The skill is `chronograph-gp-meeting-prep`.